Habit nearly trips up a developer at a tile-and-flooring retailer: she reaches for `ant auth login` before configuring trace forwarding for a design assistant on Claude Models on Google Cloud (Anthropic managed). On that platform, managing telemetry destinations, which tell the Claude API where to deliver OpenTelemetry spans, relies on Google Cloud credentials, whether you use the SDK, the `ant` CLI or HTTP requests. With the CLI, skip `ant auth login` and clear other CLI credentials, such as `--profile` and `ANTHROPIC_API_KEY`. For direct HTTP requests, such as with cURL, use the base URL for organization-level routes, the one ending in `/claudeOrganization/invoke`. Her IAM role matters too: `roles/claude.admin` can add and change destinations, while `roles/claude.user` can view them with the API.